Whether the target is an entire session or just one of its threads, archiving on Claude Models on Google Cloud (Anthropic managed) requires the same IAM permission. Both `POST /v1/sessions/{session_id}/threads/{thread_id}/archive` and `POST /v1/sessions/{session_id}/archive` are authorized by `sessions.archive`, not by `sessions.update`. Google Cloud answers with an HTTP 403 error when the caller lacks it, as happens with only the Viewer role (`roles/claude.viewer`). The User role (`roles/claude.user`) and the Admin role (`roles/claude.admin`) both supply `sessions.archive`.